**Q: As a vendor, I figured our own EFS approval would spare our customers any paperwork. They chat freely with Claude in our product. Correct?**

Not by default. A product where outside people prompt the model and receive open-ended responses is a promptable offering, and your application for Enterprise Frontier Safeguards (EFS, in beta) doesn't cover it. Each customer needs to apply for EFS or for Legacy zero data retention (Legacy ZDR). The exception is when Anthropic lets you, the vendor, check customer eligibility yourself. A company that applies because a software vendor asked it to follows the "Apply from a vendor's link" process instead of the standard application, so point your customers there.